**What works under Run directly on this PC**

With **Run directly on this PC** enabled, the setting that moves Claude Science code out of the virtual machine and onto Windows, Claude can run Python with pip packages, programs in your Program Files folder, and R scripts using the R you've installed. The package source depends on the Claude desktop app version. From 19.39161 on, packages come from your organization's package mirror if it has one, and installs fail when that mirror needs a login. Older versions pull from public PyPI.